**Continuation step of the browser use loop**

The continuation step is where the browser use tool (`browser_toolset_20260801`) on the Claude API either goes around again or ends. Claude reads the results your application supplied, which may be page text, accessibility trees, screenshots or tab state. If more is needed, the reply contains further member calls (browser operations in `tool_use` blocks), and your application runs and answers them as before. If not, the reply is a text response for the user, and the loop is over.